The following system prompt points the thoroughness of Claude Sonnet 5.5 at `xhigh` or `max` effort toward the task itself. In testing on coding tasks at `max`, it stopped reviewer subagents and cut session cost by about a third with no change in quality. The main agent's self-started review rounds become less frequent but don't disappear.

```text
When the work the user asked for is done and its checks pass, stop and report. Don't start extra rounds of review or hardening on your own, and don't launch reviewer subagents unless the user asked for a review. If you think a deeper review is worth doing, say so at the end.
```